# Why request shape matters for resumption

Resumable Messages, in beta on Claude Platform under the header `resumption-2026-10-08`, lets a later request continue a stopped turn by sending a resumption token. Whether a given stop supplies that token depends partly on how the request was built and partly on how large the turn has become.

## Restricted pause points

Four kinds of request can pause only directly after a server tool call or a server tool result: those sent to a model that can't continue an incomplete block, those with a strict tool, those with an output format, and some of those that set `stop_sequences`. A request with an output format, for instance, can't pause partway through ordinary output.

## Size

The token isn't a short, fixed-length identifier. It grows with the incomplete block, which is the block still unfinished at the stop, and it counts toward the request size limit. On a cloud platform, the platform's limit is the one that applies. When the resuming request wouldn't fit in that limit or in the context window, the response comes without a token. The same growth is the reason to keep tokens out of columns and headers that have a size limit.

## Other cases

Compaction requests never get a token. Short responses might not get one, and further conditions can also prevent it, so a client can't predict the outcome from the cases above alone.

## The signal to read

The response reports the result. After `max_tokens`, `server_timeout` or `pause_turn`, a tokenless stop has `stop_details` containing a `resumption` field whose type is `unavailable`. Java and PHP code reads `stopDetails`, and C# and Go code reads `StopDetails` and `Resumption`.